**Q: Auto mode is missing from the Claude tab in our third-party Claude Desktop deployment. How do we get it, and will every task default to it?**

An administrator has to enable it. In Claude Desktop on third-party (3P), a task in the Claude tab offers the **Auto** mode when an administrator sets `autoModeEnabled` to `true`, and the mode also needs a model that supports it. Turning it on doesn't make Auto everyone's default. A new task starts in whichever mode the user last picked on that device, or in **Manual** when the user hasn't picked one yet. Scheduled tasks are handled separately, because they have their own permission mode.